**Q: First Canva rate-limit error in a social-content-engine session: what happens?**

In the Okonkwo Mechanical worked example for this skill, part of Anthropic's small-business plugin, Claude waits 60 seconds and retries only the candidate design that hit the error. The error arrives at row 4 of the calendar, and the retry succeeds.

The owner is not told about it. The example's reasoning is that a transient spike "costs a minute and no decision." Quiet handling applies to the first rate-limit error of a session only; a second one would have stopped the run and put a choice to the owner.